An application in which precise retrieval is critical has particular reason to accept slower and more expensive searches in exchange for better-ordered results. Many applications find that exchange worthwhile, according to Claude Academy's Vertex AI course: the accuracy gained outweighs the wait for an additional LLM call and the cost of making one on every search. The technique being weighed is re-ranking, where Claude reorders the documents that a search has returned.